**Role requirements for skills, memory stores and memories in Terraform**

`anthropic_skill`, `anthropic_beta_memory_store` and `anthropic_beta_memory` have different role requirements when the Anthropic Terraform provider uses a login on the Claude API. Skills need at least a developer role, even for reading. The two memory types, which call a beta API, need no developer role. A personal key scoped to a workspace is limited by its owner's role too, and that limit includes skills and reading environments (`anthropic_beta_environment`).